A developer whose company makes a recipe app is tidying up the routing table that sends each feature's Claude requests to a workspace. One workspace has Anthropic retaining no prompts or responses, and she wants to annotate it as "accepts any kind of data" so that teammates can default to it.

That workspace uses Enterprise Frontier Safeguards (EFS), the beta Zero Data Retention offering, and one category is barred from it: protected health information (PHI) must not be sent to a workspace that uses EFS. EFS is not a HIPAA-eligible service, and it is not covered under an organization's Business Associate Agreement (BAA) either. Being Zero Data Retention doesn't change those two points. The correct annotation reads "do not send PHI," and any workload containing PHI has to run somewhere other than an EFS workspace.